**Q: I assumed most MCP enhancement proposals in the index were still pending. How many are actually finished?**

Nearly all of them are finished. The Model Context Protocol (MCP) index of Specification Enhancement Proposals (SEPs) lists 46 proposals: 45 have status Final and 1 has status Accepted. Final means the SEP is finalized with its reference implementation complete, while Accepted means it has been accepted and is awaiting a reference implementation.

The single Accepted proposal is SEP-3398, "Release Cycle Updates", created on 2026-09-17. Every listed SEP also carries one of three types: Standards Track, Extensions Track or Process. SEP-3398 is of the Process type.